`user_profile_id`, `workspace_id` and `workspace_uuid` are optional fields of the `anthropic_access` activity, which the Claude API lists through `GET /v1/compliance/activities` when an Anthropic employee has accessed customer data. `user_profile_id` is the tagged ID, such as "uprof_01HX...", of the user profile the data was created under, and it is present only when the data was created under a profile. `workspace_id` is a tagged workspace ID, such as "wrkspc_01HX...", left unset when the data is not attributed to a workspace. `workspace_uuid` holds the workspace's ID as a UUID and is deprecated; use `workspace_id` instead.